**I went to hook GitHub up to Claude Tag, and the Git providers page gives me no accounts to link, just a button under the table that says "Enable GitHub integration." What does that mean?**

That button means the GitHub connector is turned off for your Claude organization, and while it's off, no accounts to link are listed. Click **Enable GitHub integration** to turn the connector on. From there you can continue with the usual flow on **Organization settings > Git providers** (`claude.ai/admin-settings/source-control`): select **Link** next to an organization whose row reads **Not linked**, or use **Add organization** to install the Claude GitHub App on an organization that isn't listed.